**Worked example: API calls succeed, events never arrive**

Suppose a developer has a Zoom app that uses the Chatbot and Team Chat modules of `@zoom/rivet`. Its API calls return normally, but no event handler fires. The developer works through the Rivet SDK 5-Minute Preflight Runbook from the partner-built Zoom plugin in `anthropics/knowledge-work-plugins`.

**Surface.** The runbook begins by confirming a server-side Node.js integration on `@zoom/rivet`, then the modules involved. Chatbot and Team Chat are two of the seven it lists, alongside Meetings, Phone, Accounts, Users and Video SDK. It also asks whether the app needs event receiver mode, API-only mode, or both. This app calls APIs and takes in events, so the answer is both.

**Symptom.** The runbook's decision tree has a branch for working API calls with failing events. It blames a wrong endpoint URL, port or path (`/zoom/events`), or a bad webhook token.

**Order of startup.** The developer compares the code with the runbook's lifecycle. Module clients are instantiated first with auth and receiver options, and webhook listeners are registered before traffic. The client servers then start, and each module's port is noted. After that, `/zoom/events` is exposed for each active receiver endpoint, and API calls go through `client.endpoints.*` as the final step.

**Names and subscriptions.** Two further checks remain. Event names must match exactly, so a listener meant for `bot_notification` or `interactive_message_fields_editable` is compared character by character. Each module's webhook endpoint is then compared with the Marketplace subscription settings, which the runbook says to keep aligned.